The 2026 State of AI Agents Report calls context the real bottleneck for enterprise AI. For some organizations, it says, costly data modernization and investments to surface contextual information may be the primary bottleneck for AI adoption. The report also warns that companies whose data is fragmented or siloed will struggle to unlock sophisticated AI use cases.